# How Claude Code Review is priced and billed

Claude Code Review, the Claude Code service that reviews pull requests, has no flat price per review. An organization's total comes from two quantities: what each review costs and how many reviews run.

Four things push the cost of a single review up or down:

- the review level chosen for it
- how large the change is
- how complex the code around the change is
- how many candidate issues have to be verified

The number of reviews is a separate matter, set by how often reviews run in each repository.

Billing is based on token usage and is paid through usage credits. Those charges are separate from the usage included in the organization's plan. The organization is the payer in every case. A developer who opens a pull request is not billed for its review, and neither is a developer who asks for one.

The charges land on the organization's Anthropic bill. This holds even when the organization runs other Claude Code features through Amazon Bedrock, Google Cloud's Agent Platform, or Microsoft Foundry.

Code Review starts without a monthly spend limit of its own, and a trial of a plan is no exception. A cap for the service exists only after someone sets one. To set it, open claude.ai/admin-settings/usage and configure the limit for the Claude Code Review service. That limit covers the whole organization.